Who on a product team can prepare an OAuth app so that customers pay for their own Claude usage? From creating the app in the Claude Console through giving the back end its identity, no step of the Linked billing (beta) setup is exempt from the same permission check. The person doing the work needs the Admin role in the Claude organization that the developer's product belongs to.